A patent-landscape research tool has month-long threads in which users hopped among Claude Mythos 5, Claude Opus 5 and Claude Sonnet 5.5. The team wants to finish them on Claude Mythos 5.2, with occasional turns on Claude Fable 5.2, and fears starting cold.

No special handling is needed. Thinking blocks carry earlier reasoning, and Claude Fable 5.2 and Claude Mythos 5.2 read each other's. Both also read blocks from Claude Fable 5.1, Claude Mythos 5.1, Claude Fable 5, Claude Mythos 5, Claude Opus 5.5, Claude Opus 5, Claude Sonnet 5.5, Claude Haiku 5.5 and earlier Opus, Sonnet and Haiku models. Every move from those models onto either one is an upgrade that keeps the reasoning, on every platform that offers both models.

The history should go out unedited, since both models enforce the unchanged-history (prefix) check on every account.